Dana leads a four-person design team at a furniture retailer. Slide decks, landing pages and support emails written with Claude keep arriving in the wrong shade of green and the wrong tone, and her team fixes them one at a time after they ship.

Claude Cowork fits this problem. Claude Academy has a use case called "Encode the brand as a skill," in which a design team turns its existing brand documents into a shared skill, a reusable command named /on-brand. The aim is that every Claude output across the organization stays on-brand. It is listed as taking about 15 minutes. Dana would connect her tools, give Claude a folder holding the brand docs, and ask it to turn them into /on-brand, covering color tokens, typography, spacing and voice rules.